**`next_page` and `page` in List Work Items**

`next_page` is a field in the response of the Claude API's beta List Work Items endpoint (`GET /v1/environments/{environment_id}/work`). Its value is a string or null, and the string is an opaque cursor for fetching the next page of results. `page` is the matching optional query parameter: it takes the cursor from the previous response. Together they implement the endpoint's cursor-based pagination.

```
GET /v1/environments/{environment_id}/work?page=<next_page value>
```